To let an agent reach a new pricing server on an unusual address block, a grocery chain's developer added a single range to the proxy's allowlist. The pricing server now answers, but the inventory server at a `10.` address, which worked yesterday, is being refused.

This follows from how the proxy in MCP tunnels on Claude Platform (research preview) treats `upstream.allowed_ips`. Without the setting, the proxy dials the RFC1918 private ranges. Once the setting is present, it replaces that default rather than extending it, so her one-entry list dropped the range that the inventory server uses.

The repair is to list the private ranges of her other upstream MCP servers alongside the pricing server's CIDR. These entries restore the full default:

```yaml
upstream:
  allowed_ips:
    - 10.0.0.0/8
    - 172.16.0.0/12
    - 192.168.0.0/16
```

The narrowest CIDR covering the pricing server goes in as one more item.